Claude Code's seven customization methods each have a purpose assigned by Anthropic. CLAUDE.md files hold always-on project context, and rules carry hard constraints. Skills are for reusable procedures, subagents for delegated work, and hooks for deterministic automation. The last two methods, output styles and appends to the system prompt, share a single purpose: making global changes to how Claude Code behaves.